Nadia owns a yoga studio and usually sends her accountant a pile of exports with an apologetic note. She wants to hand over something organized, but she doesn't want software deciding how her books get corrected.

The /close-month skill in the Claude for Small Business plugin produces a close packet with two parts. One is a reconciliation spreadsheet in which every transaction is either matched or flagged. The other is a one-page plain-English summary that she can forward to her accountant. Nadia asks Claude to close out the month, explains the flagged items, and receives the packet ready for the accountant to work from.

Claude's role stops at preparing the reconciliation. The call on what to change in the books stays with Nadia and her accountant.